Choosing between the two speech features in the Claude mobile apps depends on the kind of exchange a person wants. If they want to avoid typing but still send a written prompt and read a written answer, the feature is dictation. If they want to talk with Claude and hear it talk back in a full spoken conversation, where Claude can use their connected tools, the feature is voice mode.